**I jump between VS Code, a JetBrains IDE, and the cloud during the day. Where will the skills from my MCP servers actually be usable in Claude Code?**

Locally, MCP skills work in the VS Code extension, in local sessions you start in the Desktop app, and in a terminal, including a terminal in JetBrains IDEs.

For cloud sessions, it depends on how the session starts. Those you start at claude.ai/code or in the Desktop or mobile app support MCP skills. Those started with `claude --cloud` or from Slack don't, and neither do scheduled tasks, claude.ai project threads, or self-hosted environments. Your plan, model, connection, and organization's compliance settings have to support the feature as well.